# Questions about regulated environments: Microsoft 365 and Claude Desktop on third-party inference

Claude Desktop on third-party inference reaches Microsoft 365 through either a remote connector, hosted by Anthropic, or a local connector, built into the desktop app.

*Which connector should an organization that follows HIPAA compliance use?*
The local one. Anthropic's hosted Microsoft 365 server has not been evaluated for HIPAA compliance.

*Does the local connector keep Microsoft 365 content on the device?*
Not entirely. Microsoft 365 traffic stays between the user's device and Microsoft, and no Microsoft 365 data or tokens cross Anthropic's infrastructure. Anything Claude reads, however, becomes part of the conversation, and that goes to your inference provider.

*Are there providers where PHI (protected health information) must stay out of sessions?*
Yes. Claude Desktop on Claude Platform on AWS and Claude Desktop on Claude Models on Google Cloud (Anthropic managed) fall outside Anthropic's BAA (business associate agreement). Enabling HIPAA readiness doesn't change that, so keep PHI out of sessions on those providers.

*What is needed for US Government clouds?*
With the local connector, support is built in, and you set `azureCloud` for GCC High and DoD. With the remote connector, a separate connector deployment is needed; contact your Anthropic representative.

*How is content blocked by Microsoft Purview sensitivity label?*
For the local connector, you list the labels to block in its `sensitivityLabels` configuration. The remote connector doesn't apply that list and follows the labels blocked for your tenant by a Claude Enterprise organization.